Elena looks after observability for a media company. Every Claude Code installation there exports events and metrics through OpenTelemetry, a few machines have tracing on as well, and some have feature-flag fetching turned off. Developers want to try scripted tool calls, and Elena has to choose which version to roll out.

The developers are asking for Code Mode, an experimental Claude Code feature in which Claude writes JavaScript that makes several tool calls in one step. Its base requirement is v2.1.323, but telemetry settings raise it:

* Feature-flag fetching off: v2.1.329 or later
* OpenTelemetry events and metrics on: v2.1.329 or later
* Tracing on: v2.1.333 or later

Most of Elena's fleet needs v2.1.329, and the machines with tracing need v2.1.333. Rolling out v2.1.333 or later covers all three settings, and `claude --version` confirms it on each machine.